**Advice column: a museum kiosk on a tight budget**

*We generate exhibit webpages, short captions and ticket totals with Claude Opus 5.6 on the Claude API. Which prompts should we add?*

Take the outputs one at a time.

**Webpages.** Claude Opus 5.6 keeps visual work such as webpages, artifacts and 3D scenes simple unless you ask for more. Put this in the `user` message that requests the page:

```text
Make visuals look better.
```

Most visuals improved with it, illustrations and graphics above all. The price was about 15–40 percent more output tokens and considerably longer requests.

**Captions.** If the display can't hold more than its limit, add Anthropic's word-limit text to the system prompt. It opens: "When you're given a maximum word or character count, by the user or in these instructions, aim for about 70% of it, because your replies come out longer than you estimate." Nearly every reply fit in Anthropic's testing, and most came in about 20 percent under. The model may still exceed the limit to include safety information. Skip this text if your limit is only a preference.

**Ticket totals.** When asked for only a number at the `low` or `medium` effort level, Claude Opus 5.6 occasionally skips steps and miscalculates. Tell it in the system prompt to work the calculation out step by step, in its thinking or with a tool, before it gives the number. Errors fell significantly in Anthropic's testing, and output tokens rose very little.

**Schedule.** No added prompt is needed to get a time estimate. Ask about one page or the whole roadmap. The figure is rough and usually assumes that the model does the work, so state it in the prompt if your staff will build some pages.